**I'm writing up latency ideas for our Claude API app and haven't run anything yet. OK to put "saves about 2 seconds" as a guess?**

Leave the seconds out. A figure in seconds should come only from actual timing, because readers will take it for a measurement. For changes you haven't timed, use relative sizes: largest, medium or small. You might label one idea "largest" and another "small", with the evidence from your code or logs beside each. When you do time a change, run the current setup alongside it on the same tasks from the same client, since latency varies with traffic load and time of day. If the difference falls inside the noise, report "can't tell".